**Session tool runner: how long a custom tool call may take**

The session tool runner is a helper that serves custom tools for Claude Managed Agents, and each call it serves gets 325 seconds. `EnvironmentWorker` has the same allowance. Creating the session with async tools, which let the agent keep working while calls run, leaves these limits in place, along with the limit of about 5 minutes for `bash`. A custom tool that your own code answers without either helper is the exception: it has no limit, which makes it the choice for longer work.